**`workspace_ids`, `applies_to_all_workspaces` and service account membership**

When a Claude API federation rule (a `FederationRule`, which binds an external OIDC identity to Anthropic) is enabled through `workspace_ids` or `applies_to_all_workspaces`, its target service account must be a member of the workspace that the minted OAuth access token is scoped to. The service account is implicitly a member of the default workspace. Rules that carry only the legacy `workspace_id` binding are the exception and do not enforce this membership requirement.